Olga maintains an open-source SDK for building Model Context Protocol (MCP) servers. Users have filed an issue asking the library to fill in caching values automatically so they don't repeat them in every handler, and a contributor claims the library is non-compliant until it does.

The values come from MCP proposal SEP-2549 (Final, created 2026-04-09): the time-to-live `ttlMs`, which says how many milliseconds a result may be considered fresh, and `cacheScope`, which says who may cache it. The proposal lets SDK maintainers choose to add defaults for both to simplify adoption, but doing so is not required for compliance.

Olga can accept the request as a convenience or decline it. The duty on servers is a separate matter: they MUST provide `ttlMs` on the covered results and must declare a `cacheScope`. She consults the current MCP specification for changes made after the SEP was finalized.